Zingage made a judgment call in a scenario from Anthropic's case study on the Claude-powered home care platform. An elderly patient fell at home on a Saturday evening, was cleared by EMS, and refused hospital transport. Zingage escalated to the on-call administrator and got no response. It decided that a fall requiring EMS, with the patient home alone, warranted notifying her son. It then coordinated a wellness check, updated the family, and documented every step, taking 56 minutes with zero human administrator involvement.